A market research startup moved its report-writing agent from Anthropic's cloud sandboxes onto its own hardware. The script that used to look for finished reports in `/mnt/session/outputs` now fails because the folder is missing, and nothing has been uploaded anywhere.

Self-hosted sandboxes in Claude Managed Agents (beta) do not have that directory. On Anthropic's cloud sandboxes, the session's system prompt instructs the agent to copy its final deliverables to `/mnt/session/outputs`. In a self-hosted environment the system prompt omits that instruction.

The reports are wherever the agent wrote them, which is typically somewhere under the worker's working directory. The worker, the process that runs the agent's tools on the startup's host, does not upload them. To get a predictable location, the developer names the full path of a directory that the worker's file tools can write to in the agent's system prompt, and points the script there.